**Checking my understanding of the Claude Office add-in: if the same setting is in the manifest, on the user's Entra account and in a bootstrap response, the bootstrap value wins. Right?**

Right. The order has three levels. Per-user extension attributes, the values written on a user's Entra account, override manifest params. A response from a bootstrap endpoint, which you host to supply dynamic config to the add-in, overrides both. If `gcp_region` appears in the manifest and on a user, that user gets the attribute's value, unless the bootstrap response also supplies `gcp_region`, in which case the bootstrap value applies. Extension attribute values are limited to 256 characters each, and the attributes are read only when the manifest has `entra_sso=1`.